**Q: Can Anthropic copy my plugin's description and docs onto its directory listing? Do I get paid for that?**

Yes, it can, and no royalty is owed. Submitting a plugin or other software to an Anthropic directory grants Anthropic licenses, under the Anthropic Software Directory Terms, to reproduce, display, and distribute descriptions of the software and its documentation. This covers material that you provide directly and material made available through the software itself. The licenses are royalty-free and worldwide, and they are non-exclusive. They are tied to a purpose: Anthropic's use is in connection with presenting your software in its Directories, the term for any Anthropic directory, repository, surface, or similar offering.